**`events/stream`: push delivery in MCP Events**

`events/stream` is the push delivery method of the MCP Events extension (SEP-3415, Final, created 2026-10-05). The client opens one long-lived JSON-RPC request per subscription, and the server delivers events as they occur. The request's `id` enables cancellation with `notifications/cancelled`. It is also echoed in `_meta` on every `notifications/events/*` message, which lets a client demultiplex concurrent streams on stdio.

```json
{
  "jsonrpc": "2.0",
  "method": "events/stream",
  "id": 1,
  "params": {
    "name": "email.received",
    "arguments": {"from": "*@anthropic.com", "redact_pii": true},
    "cursor": null
  }
}
```